When designing an evaluation for Claude, the central choice is to make it fast and inexpensive to score. The reason lies in how the two main expenses behave. Questions and their golden answers, the references used for comparison, are usually written once and seldom redone. Scoring the outputs, by contrast, is paid for again on each run, and runs are likely to be frequent. "Building evals", published in the Claude Cookbook on March 3, 2024, sets out this contrast between a fixed writing cost and a repeating grading cost.